**Q: A coworker told me the cutoff for using Claude Code subagents is around ten files or three separate jobs. Did she get that right?**

Her numbers match Anthropic's rule of thumb. The April 7, 2026 guide to Claude Code subagents says: "When a task requires exploring ten or more files, or involves three or more independent pieces of work, that's a strong signal to direct Claude toward subagents." Either condition counts on its own, and the pieces of work need to be independent of one another. The guide offers this as a pro-tip and calls it a strong signal for handing work to these isolated Claude instances.